An insurance broker's tooling team found two items in its account notes: a signed Business Associate Agreement (BAA) with Anthropic, and HIPAA readiness switched on in one of its two organizations. The team wants a safeguards beta for an internal spreadsheet-formula helper and assumes both items disqualify it.

Only the second item does. On Claude Platform on AWS, a BAA on its own doesn't keep a company from using Enterprise Frontier Safeguards (EFS), which is in beta. An organization with HIPAA readiness turned on can't get EFS, so the helper can't use it there, and the other organization is the candidate. EFS still isn't a HIPAA-eligible service and isn't covered under the BAA, so protected health information must not go to an EFS workspace. A BAA combined with Legacy Zero Data Retention calls for a new organization.